**`ldd --version` and the C library on Linux hosts for Claude Desktop**

The command `ldd --version`, run on a Linux host, checks whether the host's C library is suitable for Claude Desktop SSH remote sessions. In these sessions, Claude Desktop runs a remote server and the Claude Code engine on the host. The library must be either glibc at version 2.17 or later, or musl.

```
ldd --version
```

Run the command on the host, not on the user's device.